The cookbook-audit skill in the anthropics/claude-cookbooks repository states that Anthropic Cookbooks are not pure tutorials. According to the skill, a cookbook assumes that its users already have basic technical skills and familiarity with the API. Each cookbook states its prerequisites clearly, and users who want to learn more about a topic are directed to the Academy.